**Q: I've maintained our Compliance API integration for a while, and I assumed access was tied to which seat tier people hold. With Standard and Premium going away in Claude Enterprise, won't that link break?**

That link doesn't exist. The Compliance API does not reference seat types at all, so when Anthropic converts your organization's Standard and Premium seats into usage-based Claude Enterprise seats, your Compliance API access and your existing keys are unaffected and continue to function. Seat names do appear in other places: seat type labels change, billing line items use the new name, and SCIM group mapping labels may need updating. The Compliance API is not on that list.